**Post-incident review: a bug-fix bot whose sessions failed to create**

*Background.* A team's bot opens a Claude Managed Agents (beta) session for each reported issue and expects a pull request back. A PR per issue is a deliverable in its own right, so each session rightly carries an outcome: a task with a rubric, sent as a `user.define_outcome` event. The bot's short replies to reporters have no outcome and need none.

*First failure.* To save a round trip, the team moved the outcome into the session's `initial_events` array, which is supported: it is the same event under the same rules. A refactor dropped the `rubric` field, and the whole create request came back as a 400. The rubric is required, written as Markdown with explicit criteria that can be graded independently. The team uploaded one shared rubric with `client.files.upload(...)` and now references it in every session as `{"type": "file", "file_id": ...}`. The inline form, `{"type": "text", "content": ...}`, is equally valid.

*Second failure.* An engineer added another `user.define_outcome` for release notes to the same array. More than one such event in `initial_events` also rejects the entire create with a 400, so the extra event was removed.

*Missing input.* The outcome was worded generally as "fixes the reported bug", and nothing gave the agent the report. An outcome normally needs no `user.message`, because the agent starts working on receipt. A general outcome like this one is the single exception. The bot now sends one `initial_events` array that holds the bug report as a `user.message` first and the outcome second.